The Pega Blueprint connector, which gives Claude access to the generation engine of the Pega Blueprint application design tool, produces designs that can be reviewed and then built. A user can review the generated design conversationally, by discussing it with Claude. The design can then be carried into the Pega Platform, which is where the build takes place.